**I've got both PDFs and plain text to push to Claude's Files API from Go. How does the upload know which kind of file it's getting?**

You tell it with the `anthropic.File()` helper. The `File` field of `anthropic.FileUploadParams` takes an `io.Reader`, Go's interface for a stream of bytes, and the helper attaches a filename and a content type for the multipart encoding of the upload. For your two cases, with `f` and `report` opened through `os.Open`:

```go
File: anthropic.File(f, "upload_me.txt", "text/plain"),
```

```go
File: anthropic.File(report, "report.pdf", "application/pdf"),
```

Put either line in the params you pass to `client.Files.Upload`. Calling `client.Files` without a beta header requires Claude API Go SDK 1.65.0 or later.